Switching off an organization setting won't unprotect claude.ai projects that began as protected while it was on. Protection limits a project in the new projects experience to devices that people registered as trusted, and a private project created on such a device can have it from the start when the setting is enabled. To check its state, open **Organization settings** in claude.ai, go to the Capabilities page at claude.ai/admin-settings/capabilities, and look under **Remote sessions** for **Require trusted devices**.